**Q: We moved from Team to Enterprise and got a monthly credit for it. Finance says it stopped. Is there an audit event for someone switching it off?**

Look for `claude_enterprise_upgrade_credit_updated` in the Compliance API's activity feed. It concerns the monthly usage credit that an organization receives for upgrading from the Team plan to the Enterprise plan. The activity is written when an organization admin cancels that credit, and also when an admin turns it back on. The recurring monthly charge that accompanies the credit is cancelled or resumed together with it. Since one type covers both directions, a match may be a cancellation or a reactivation.

```
GET /v1/compliance/activities?activity_types[]=claude_enterprise_upgrade_credit_updated
```